March 13, 2025 is the change log date of the second text editor tool version, the one tuned for Claude Sonnet 3.7. That entry also marked the introduction of standalone documentation for the tool, which Claude uses to view, create and edit text files. In capabilities, the version matched its predecessor `text_editor_20241022` exactly, including the `undo_edit` command. The identifier of this Claude Sonnet 3.7 version is `text_editor_20250124`.